**Q: I remember needing a `PreToolUse` hook just to make `can_use_tool` work in the Python Claude Agent SDK. Is that still required, and how should I call `query()` for clarifying questions?**

It depends on your version. Before SDK 0.2.140, you must also register a `PreToolUse` hook returning `{"continue_": True}` to keep the input stream open for `can_use_tool`. The call below omits the hook, passes an async generator as `prompt`, and prints the result on success:

```python
from claude_agent_sdk import ClaudeAgentOptions, ResultMessage, query


async def prompt_stream():
    yield {
        "type": "user",
        "message": {
            "role": "user",
            "content": "Help me decide on the tech stack for a new mobile app",
        },
    }


async def main():
    async for message in query(
        prompt=prompt_stream(),
        options=ClaudeAgentOptions(can_use_tool=can_use_tool),
    ):
        if isinstance(message, ResultMessage) and message.subtype == "success":
            print(message.result)
```

Here `can_use_tool` is your own callback, which handles `AskUserQuestion` and tool approvals.